Under 10 minutes, almost no computation and a 3-line argument: that is the typical shape of a win that Anthropic's math-olympiad skill attributes to one of its stages. The agent in question is handed everything proved so far together with a single unresolved case, and it discovers that the division into cases was hiding a short unified argument. Sustained attention rather than raw compute is what the skill credits for this outcome, and the stage it is describing is deep mode.